# Design Note: How Repository Access Widens Across MCP Roles

The Model Context Protocol (MCP) project ties repository access to the roles on its Contributor Ladder, and the scope grows from one role to the next.

**Opening pull requests.** The specification repository has its own rule: pull requests there come from Members, the project's established, active contributors. The rule does not extend across the project. Any other MCP repository states its pull request rules in its own contributing guide.

**Merging within an area.** A Maintainer, the steward of a named area such as an SDK or a tool, holds merge rights in the areas they own. The names of Maintainers appear in `MAINTAINERS.md` in the `modelcontextprotocol/modelcontextprotocol` repository. The role also lets its holder sponsor Members, Maintainers and Specification Enhancement Proposals (SEPs), and it includes a place in roadmap and prioritization discussions.

**Administering every repository.** Core Maintainers lead the technical work of the project as a whole and have administrative rights on all repositories. Entry is by invitation, following sustained contribution as a Maintainer.

**Administering repositories and infrastructure.** Lead Maintainers hold administrative rights on all repositories and also on infrastructure, which is where their access goes beyond that of Core Maintainers. Because it is a founding role, only founders and their successors hold it.

| Role | Access | How it is entered |
| - | - | - |
| Maintainer | Merge rights in owned areas | After at least 6 months as Member |
| Core Maintainer | Administrative rights, all repositories | Invitation |
| Lead Maintainer | Administrative rights, all repositories and infrastructure | Founders and successors only |